`permissionDecision: "allow"`, returned by a Claude Code `PreToolUse` hook (one that runs before a tool call), skips the interactive permission prompt. Deny and ask rules, including enterprise managed deny lists, still apply. Prompts also remain for reads from network paths, for MCP tools marked `requiresUserInteraction`, for tools an Agent SDK app marks `always_ask` unless the permission mode approves the call, and for connector tools the organization set to `ask` in sessions where that setting reaches Claude Code.

```json
{"hookSpecificOutput": {"hookEventName": "PreToolUse", "permissionDecision": "allow"}}
```